**Q: Coming from IAM-style policies, I expect deny to override allow in the Claude Office add-in's `access_policies`. Does it? How do multiple rules combine?**

It does: a matching `deny` beats a matching `allow`. Statements OR together, and the identifiers listed within one resource also OR together, so a single matching identifier is enough.

Watch the first `allow` you write for an `(action, resource type)` pair, such as `addin.access` on `open_file`. It flips that scope to default-deny, so only files matching an `allow`'s identifiers pass. Two smaller rules also apply. A resource needs at least one identifier, since an empty `identifiers` array never matches. The `description` field is inert prose that surfaces in UI copy and telemetry and is never used for matching.